The Organizations page in Claude's centralized management console (admin.claude.com, in beta on Enterprise plans) lists every child organization under the parent organization, which represents the company. Each entry shows a type, for example Claude Enterprise, Claude Team, or Claude Platform, and an ID. Selecting "Invite" under Merge organizations brings an existing organization under the parent. Invites are self-serve for Claude Platform organizations and Team plans on one of the parent's verified domains. A Claude Enterprise organization is added by contacting the account team, and Claude Platform organizations bought through the AWS or Azure marketplace can't join a parent.